**There's a skill called more-gohighlevel-tools in Conversations & SMS for GoHighLevel. When is it supposed to come into play?**

`more-gohighlevel-tools` is the skill for everything in GoHighLevel outside conversations. It reads or changes any other part of GoHighLevel, and it can also show everything MakeBox is able to do there. Its description sets the condition this way: "Use when no other installed skill fits, always before the first tool call." In other words, it serves as the fallback when a request matches none of the installed skills, and in that case it is to be used ahead of the first tool call. The plugin's seven other skills cover conversation work such as replying, summarizing and scheduling.